`user_profile_id` is a query parameter that narrows a platform's poll for Enterprise Frontier Safeguards (EFS) Safety Cases to one customer, and its value is that customer's user profile ID. Java names it `userProfileId`, PHP `userProfileID`, and C# and Go `UserProfileID`. The filter can miss a Safety Case. To check, list without the parameter and match `transcripts[].user_profile_id`, which is `transcripts[].userProfileId` in Java, `transcripts[].userProfileID` in PHP, and `Transcripts[].UserProfileID` in C# and Go.